Connecting Claude activity to the people using an application is the stated purpose of one entry on Anthropic's list of tracing partners. That entry is Mixpanel, which takes OpenTelemetry (OTel) traces tied to the application's users. The Claude API and the Anthropic SDK create these traces, each of which records a single request in full, and they are delivered with the OpenTelemetry Protocol (OTLP).